Stale examples, contradictory rules and dated configuration are three prompting anti-patterns that Anthropic listed for frontier Claude models in September 2026. Few-shot examples tuned to an older model's failure modes can teach a frontier model to imitate long reasoning chains on requests that don't need them. Contradictory instructions can be followed more literally, degrading performance, because frontier models are better at instruction following. Settings written for an older Claude generation, such as manual thinking budgets, can be rejected by Claude Platform after an upgrade to frontier models.